**An image or document URL that the Claude Messages API cannot fetch**

Some requests to the Claude Messages API point to images or documents by URL. When a download from such a URL fails, for one file or for several, and another attempt is not expected to help, the API answers with status 400. Resending the same request is therefore the wrong response. The caller looks at the blocks named in `paths` and, for each one, corrects the URL, supplies the content by another route, or takes the block out, and then retries. This condition carries the error code `media_download_failed`.